**I set `timeout` in the Anthropic PHP SDK and figured that also covers streams that stop sending data. Is one setting enough?**

No, the Anthropic PHP SDK keeps two independent limits. The `timeout` request option applies to non-streaming requests and defaults to 10 minutes. The `streamIdleTimeout` request option applies to a stream that has already started, and it sets how long that stream may deliver no data before it fails. Its default is 5 minutes. Both values are given in seconds, and both are set through `RequestOptions::with(...)`:

```php
use Anthropic\RequestOptions;

$client = new Client(
    requestOptions: RequestOptions::with(timeout: 120, streamIdleTimeout: 45),
);
```

With this client, non-streaming calls time out after two minutes, and a running stream fails after 45 seconds of silence.